Multishot prompting and few-shot prompting are two names for one technique: including a few well-crafted examples in a prompt. For current Claude models, including Claude 4.6 and later models and Claude Haiku 4.5, examples rank among the most reliable ways to steer three properties of the output, namely its format, its tone and its structure. They also improve how accurate and how consistent the responses are.